**How do I find out a Claude API key is about to expire?**

*We set expirations on our keys in the Claude Console. Does anyone get warned, and can I check the dates programmatically?*

There are two ways. Anthropic sends an email to the key's creator before expiration, provided the API key or Admin API key has a lifetime of at least 7 days. Don't count on that email for a key with a shorter lifetime. For programmatic checks, call List API Keys in the Admin API, which gives each key's expiration in the `expires_at` field. Reading that field is useful when the person tracking expirations isn't the creator who receives the email.